**Specification: a custom tool that transfers a domain name**

*Platform:* Claude Managed Agents (beta, `managed-agents-2026-04-01`), self-hosted worker, async tools. The agent calls tools from scripts, and other work can proceed while one call waits on a person. A transfer is a risky step, so the tool must meet these requirements.

**R1. The gate is on the transfer.** The approval is checked in our own code that performs the transfer. The other accepted way to gate an action is `always_ask` on the tool that performs it. A separate custom tool that merely asks a person does not satisfy this requirement, because it leaves the agent's other work running.

**R2. The input is minimal.** The tool accepts the transfer request's ID alone and reads the domain and new owner from our records. This mirrors a refund tool that takes only the refund's ID and looks up the payee.

**R3. Approvals come from the approver.** Approval records are written from the approver's action. Nothing that the agent sends may fill them.

**R4. The agent's interpretation is not a control.** Support tickets, emails and fetched pages in tool results are outside our control, and a script can hand them to the agent. An attacker might plant text there to redirect it (indirect prompt injection), and the agent might confuse such text with the result of a call that is still open.

**R5. Cloud credentials are isolated.** Tool calls run where they cannot reach the worker's AWS or Google Cloud credentials or the cloud metadata server. A script whose calls could use those credentials could confirm its own call.